**`group.type` in Claude Admin API rate-limit responses**

`group.type` is the response field that replaces `group_type` in the Admin API's rate-limit endpoints in Claude API version `2026-10-21`. It appears when listing organization rate limits, when listing workspace rate limits, and in the response to setting a workspace's rate limits. The old `group_type` field is no longer returned there. The rename affects responses only: the query parameter on the rate-limit list endpoints is unchanged and is still called `group_type`.